Model support, not a beta header, decides whether you can add system content after a Claude conversation is already under way. A developer planning this should confirm that the chosen model is a supporting one, and can skip looking for a header to enable it, because none is needed. The mechanism in the Claude Messages API is a `role: "system"` entry located mid-conversation within `messages`.